A sales operations developer zips his team's account-research toolkit at the end of each build and hands the file to an admin to upload. He wants a Python script to do the first publish.

The Anthropic Python SDK can create the plugin from the archive through the Plugins API, provided the company is a Claude Enterprise organization and the Enterprise Admin API key has `write:plugins`:

```python
client = anthropic.Anthropic()

with open("dist/sales-toolkit.zip", "rb") as archive:
    plugin = client.organization.plugins.create(
        files=[archive],
        release_notes="First release",
    )

print(f"id: {plugin.id}")
print(f"served_version_id: {plugin.served_version_id}")
```

The archive is opened in binary mode and passed as the only item in `files`. `plugin.served_version_id` identifies the version that members now get.

One hazard matters before this runs unattended: when an upload fails, the SDK can resend it on its own, so one call in the script may mean more than one attempt.